**Worked example: a team that usually buys takes on a sale**

Consider a hypothetical in-house M&A lawyer using the corporate-legal plugin from Anthropic's claude-for-legal repository. Her company mostly acquires other businesses, and now it is the seller. The plugin's cold-start-interview skill sets out what Claude should do at each stage.

During the original house interview, she described her review limits as "standard materiality thresholds." The skill treats that as too vague to record and directs Claude to ask for numbers, since the practice profile (the plugin config holding her house approach) is useful only when its thresholds are real ones. She also said that the company tends to buy. Claude is to capture that tendency while keeping the profile side-agnostic, because the skill forbids hard-coding buy-side and leaves posture to be set deal by deal.

When the sale begins, she runs:

```
/corporate-legal:cold-start-interview --new-deal
```

The interview asks her for:

- the deal code name
- the side, which here is sell-side and differs from her house default
- the target or acquirer name, here the acquirer
- the VDR (virtual data room) location, as a folder path or URL
- the deal lead's name
- the signing date and close date, if known
- any deal-specific threshold differences
- the outside counsel firm and its lead contact

Because sell-side is active, the skill has Claude flag that this posture is not buy-side reversed. On this deal her task is to anticipate the buyer's findings and manage what information flows outward, rather than to review documents coming in.